Each month a data analyst at a publishing house is asked how signups are going for the company's library of recorded author talks on Zoom Events. He wants to pull that report by API instead of assembling it by hand.

The Zoom plugin for Claude, in Anthropic's anthropics/knowledge-work-plugins repository, includes a reference of Zoom's classic OAuth scopes, each a named permission with its associated APIs. Two scopes there concern reports on VOD, or on-demand video, channels: `zoom_events_vod_reports:read`, described as "Zoom Events VOD reports", and `zoom_events_vod_reports:read:admin`, described as "Zoom events VOD reports". Each is associated with exactly one API, Get VOD channel registration report. That single call is the one his monthly job uses, and requesting either scope names the permission the reference pairs with it.